A standard MCP server gives Claude Code on-demand access to an outside system. Claude queries the server in the course of a task, or it subscribes to the server's events. This arrangement is good when Claude needs to read or query a system as the work requires. It is distinct from a Claude Code channel, a research preview kind of MCP server that pushes messages from non-Claude sources into your running local session.